**Why a Managed Agents session pauses with `budget_reached`**

If a Claude Managed Agents session stops issuing new model requests and reports `budget_reached` as its stop reason, it has hit its spending cap. The session is paused, and it continues after the cap is changed or removed. Spend is measured at public list rates, and the cap is written in cents: a $5 limit is "500". A cap set on a deployment applies to every session the deployment starts. The feature is called a session budget.